"Probe SDK Preflight Readiness Gate" is the Zoom plugin for Claude's use case for running Zoom's Probe SDK before user join/start flows, and it names three risks in that approach. One is renderer and report schema drift across versions. Another is that browser support changes over time. The third is incomplete cleanup, which causes residual device or network usage.